A logistics company has asked its lead engineer, Tomasz Hashemi, to move an agent prototype toward real use. His prototype came out of Anthropic's Agent SDK workshop, which teaches the Claude Agent SDK's Python API using mock data, and he wants to read fuller code that resembles what a team would actually ship.

The cookbook agents fit this need. They are production-shaped reference implementations, and the workshop recommends them as a starting point for building a real agent with the Claude Agent SDK. They sit in the `claude_agent_sdk` directory of the GitHub repository anthropics/claude-cookbooks:

```
https://github.com/anthropics/claude-cookbooks/tree/main/claude_agent_sdk
```

Tomasz can open that directory and compare those agents with his own design. The workshop lists them second, after the README and `examples/` directory of anthropics/claude-agent-sdk-python, the repository that holds the Python SDK.